With programmatic tool calling in the Claude Messages API, the code that Claude wrote waits about 4 minutes for a tool result, and that result must be a single final one. Work that ends within the wait is reported when it's done. Work that runs longer still gets one final result inside the wait, with text saying that the work continues. Claude can then obtain the output through a later tool call, for example to a tool that reports the work's status.